`tunnel_id` is the path parameter of Create Tunnel Certificate, the endpoint in the Claude API's Tunnels API (research preview) that registers a public CA certificate. It is a string holding the ID of the tunnel, in the form `tnl_...`. The value goes into the URL, `POST /v1/tunnels/{tunnel_id}/certificates`, and identifies which tunnel receives the certificate.